**For safety I run the same escape function over tab titles and tab URLs. Good practice?**

The two fields need different handling. Both come from the page and render into text Claude reads, which makes them a prompt-injection surface in the browser use tool (`browser_toolset_20260801`), but the Claude API treats them differently when it renders the `browser_state` block.

Tab URLs are rendered verbatim, so sanitizing page-supplied URLs before you populate `tabs` is your job. Titles get their double quotes and backslashes escaped by the API, so don't pre-escape them: a title you have already escaped reaches Claude double-escaped. That escaping doesn't remove hostile wording, so truncating or dropping suspicious titles is still worthwhile.